# Three principals and one key: who is allowed what in CMEK on Claude Platform on AWS

A customer-managed encryption key (CMEK) on Claude Platform on AWS is an AWS KMS key that an organization creates in its own AWS account. Three principals have a part in the setup, and each one gets different permissions.

## The AWS account root

Anthropic's sample key policy opens with this statement, which has no condition:

```json
{
  "Sid": "AccountRootAdmin",
  "Effect": "Allow",
  "Principal": {
    "AWS": "arn:aws:iam::<AWS_ACCOUNT_ID>:root"
  },
  "Action": "kms:*",
  "Resource": "*"
}
```

`<AWS_ACCOUNT_ID>` stands for the account that hosts the organization, here and everywhere else in the policy.

## The service principal

`aws-external-anthropic.amazonaws.com` receives exactly four actions across two statements. `AllowClaudePlatformOnAWSCrypto` grants `kms:Encrypt`, `kms:Decrypt` and `kms:GenerateDataKey`, and `AllowClaudePlatformOnAWSDescribe` grants `kms:DescribeKey`. Each has `"Resource": "*"` and this condition entry:

```json
"ArnLike": {
  "aws:SourceArn": "arn:aws:aws-external-anthropic:*:<AWS_ACCOUNT_ID>:workspace/*"
}
```

Take the principal's name only as Anthropic publishes it, and ignore any name that arrives by email or chat.

## The signed-in IAM principal

The person working in the Claude Console needs IAM permissions that depend on the task. `aws-external-anthropic:RegisterKey` covers adding a key, while `aws-external-anthropic:ListKeys` and `aws-external-anthropic:GetKey` cover viewing keys. Choosing the key from a list is optional and takes `kms:ListKeys` and `kms:DescribeKey`.

Attaching touches two resources, so it needs permissions on both. On the workspace side, either `aws-external-anthropic:UpdateWorkspace` or `aws-external-anthropic:CreateWorkspace` is required. On the key, the principal needs `kms:DescribeKey`, `kms:Encrypt` and `kms:Decrypt`. That list differs from the service principal's in one action: `kms:GenerateDataKey` isn't on it.